An `owner/*` entry in a Claude Tag Bundle's repository list covers every repository that Claude's GitHub App reaches in that GitHub organization, including repositories the App reaches later. `acme-labs/*` is an example. An entry such as `acme/api` names one repository. Both forms can appear in a list returned by the Claude Tag API (beta, Claude Enterprise only):

```json
"repositories": ["acme-labs/*", "acme/api"]
```